A developer who wants to adjust an existing Managed Agents session on the Claude API has four working body fields: `title` for its readable name, `metadata` for its key-value data, `budget` for its spend ceiling, and `agent` for its tools and MCP servers. None of them is required. A fifth field, `vault_ids`, is defined too, but setting it gets the request rejected because support has not arrived yet. All five belong to the beta Update Session endpoint, `POST /v1/sessions/{session_id}`.